**Turn-2 nudge: immediate advisor call rates**

The mid-conversation nudge is a user message reminding an executor model to use the advisor tool, a beta Claude API feature that lets it consult a higher-intelligence advisor model. When Anthropic tested the nudge at turn 2, most nudged attempts called the advisor immediately. The share was 74 percent on Sonnet executors and 98 percent on Claude Haiku 4.5 executors.